Phoenix by HG Insights, a Claude marketplace plugin for business-to-business (B2B) data, provides 15 tools. Its listing gives them in this order: `company_technographic`, `company_firmographic`, `company_search`, `company_intent`, `company_spend`, `company_cloud_spend`, `company_contracts`, `company_fai`, `company_operating_signals`, `company_install_time_series`, `company_gov_opportunities`, `company_gov_relationships`, `contact_search`, `contact_enrich` and `web_search`. The plugin as a whole is described as giving Claude access to technographic data (the technologies companies use) and firmographic data (company profiles).